Port 8080 has to be unoccupied on your machine before you can try the browser console of self-hosted Claude Managed Agents on Docker Compose. The console requires single sign-on, and the piece that fills this need in the quickstart is the mock sign-in provider shipped with the release. You can skip this part of the quickstart. If you do it, keep real data out of the stack, since whoever can reach the mock provider gets an administrator's token.